**Why can't I update some session metadata keys on self-hosted Claude Managed Agents?**

*I thought I could create a session first and fill in metadata later. On our server, updating one particular key returns 400.*

That key may be one that your server forwards. A self-hosted Claude Managed Agents server can forward session metadata keys in order to get short-lived gateway tokens. When it is set up that way, the forwarded metadata can't change after the session exists.

An update that adds, changes, or removes a forwarded key returns a `400` error, so adding one late fails just as editing one does. Find out which keys your server forwards, and set them with their final values in the request that creates the session.